**Q: For a quick Zoom Cobrowse prototype I figured I'd generate the token right in the browser with my SDK Secret and skip the server. That's fine, isn't it?**

It goes against the guidance in the Zoom plugin's Cobrowse preflight runbook, found in the anthropics/knowledge-work-plugins repository. The runbook says to sign the Cobrowse JWT (the JSON Web Token that a customer or agent gets before starting or joining a session) on the backend only. It also separates the two credentials: the SDK Key is used for the SDK token context, and the SDK Secret stays server-side. Your prototype therefore needs a backend that holds the secret and does the signing. If a token later comes back invalid, the signing secret is one of the first things to check.